**While porting the EFS role policies into our own tooling, I'd like to rewrite the trust conditions a bit. If I break something, the Console test will catch it, right?**

Don't rewrite them, and don't rely on the test. For Enterprise Frontier Safeguards (EFS, in beta) customer-owned storage on Amazon S3, each trust policy copied from the CloudFormation template gets one edit: set the external ID to the value shown by the **Your own tooling** option in the Claude Console's **Connect storage** dialog. Change nothing else in it.

In the permissions, replace the template's references with your own values, including your region and your KMS key's ARN. **Test setup** reads neither the permissions nor the trust policy of any role, so compare every role with the template yourself.